Attaching a vault, a collection of stored credentials, to a Claude Managed Agents (beta) session does not guarantee an authenticated connection to a Model Context Protocol (MCP) server. The platform has to find a credential, such as a `static_bearer` or `mcp_oauth` one, that points at the same server as the `url` listed in the agent's `mcp_servers`. Without one, it tries to connect with no authentication. The credential field used for this lookup is `mcp_server_url`.